Questions about the FDA, the EMA or another health authority (HA), answered with citations that are exact down to the page level and supported by exhaustive research: this is what one Claude Marketplace plugin claims to provide. The plugin is Rhizome AI. Its page on claude.com says it handles any such question and carries an "Add to Claude" link for adding it to Claude.